`settings`, required on the Claude Tag channel and workspace resources in Terraform, clears any of five values that it omits: `enabled`, `instructions`, `model`, `environment_id` and `guest_policy`. This form clears all of them:

```hcl
settings = {}
```

The channel or workspace then inherits each cleared setting, and the stored value can't be recovered. A direct Claude Tag API request (beta, Claude Enterprise only) leaves omitted settings unchanged. One exception: an apply that would clear an `environment_id` naming a restricted runner pool fails with `runner_pool_restricted` and stores none of that resource's changes.